**Checking whether a modern MCP subscription is still live**

Under the 2026-07-28 (modern-era) Model Context Protocol, subscribing to a resource opens a long-lived stream instead of setting a flag on the session, so the subscription can be connecting, open, dropped or finished. The MCP Inspector labels those states `Connecting...`, `Listening`, `Reconnecting...` and `Stream ended`. During `Reconnecting...` the Inspector sends `subscriptions/listen` again after a drop, while `Stream ended` means the closure is permanent. These labels are displayed on the stream-status badge in the Subscriptions header, which a legacy subscription has no need for.